**Q: Does a Claude Managed Agents sandbox start out as an empty, offline box that I have to prepare from scratch?**

Not if you choose the cloud option. Claude Managed Agents (beta) offers an Anthropic-managed cloud sandbox, which is a secure sandbox that has preinstalled packages and network access.

You select it when you create an environment, the configuration that determines where sessions run. A session, meaning a running agent instance that performs a specific task, then references that environment along with your agent. This fits workloads that need cloud infrastructure, where Claude has to run code and commands somewhere secure and you don't want to build a sandbox. The other choice for an environment is a self-hosted sandbox on your own infrastructure.